Picture a provisioning script that adds a credential to a Claude Tag Bundle, receives `503`, backs off and sends the identical request again. It can't know from the `503` alone whether the credential was stored. If it was, the second call to the Claude Tag API (beta, Claude Enterprise only) comes back with `credential_already_exists`. The same sequence for a domain entry ends in `domain_already_exists` when the original request had been stored.